**When traced tokens don't match billed tokens**

A token total built from OpenTelemetry data for Claude Messages API requests can be higher than what's billed. Some categories of refusal that happen before any output carry no charge, but the tokens stay on the span anyway. Canceling a request from the application doesn't erase the counts either. Both behaviors belong to the API spans, which come from the Claude API and not from the Anthropic SDK.